A Managed Agents agent fetched from Amazon Bedrock arrives, in the example 200 response, with fields that can be read in groups. Identification covers `id`, `name`, `description`, `version`, `resource_arn` and `type`, which equals `"agent"`. Timestamps are `created_at`, `updated_at` and `archived_at`. AWS identities appear in `created_by` and `execution_identity`. The remaining fields are `model`, `system`, `tools`, `mcp_servers`, `skills`, `multiagent` and `metadata`. All of them sit at the top level of the body returned by the beta Get Agent (Amazon Bedrock) endpoint of the Claude API.